Treating an empty comment as proof that the attester wrote nothing is a mistake when the data comes from `GET /v1/compliance/organizations/{organization_id}/security_posture`. This Compliance API endpoint withholds all attestation comments, even ones that the Security posture page shows. An accepted risk saved with an explanation still arrives with `"comment": null`. The response signals this at its top level, where `comments_status` reads `not_enabled` or `not_permitted`.